A team that wants Claude Code cloud sessions to reach internal services directly can move those sessions off Anthropic's infrastructure and onto machines the team runs itself, inside its own network. Only Team and Enterprise plans offer this, and it is currently a public beta. An Owner enables it with the **Allow self-hosted environments** setting, found on the **Cloud environments** admin page (claude.ai/admin-settings/cloud-environments). The capability is called a self-hosted environment.